A QA engineer for a content management system asks how anyone could show that closing off unused code leaves ordinary features working. She needs a before-and-after comparison.

Stage 1 (Default Attack Surface Reduction) of the Claude Security plugin's attack-surface-analysis skill has Claude write a regression test suite for this. It covers all basic functionality of a default install: front end, login, content creation and editing, feeds, search, API writes, or whatever the target's defaults offer. The suite is meant to pass first on the default install before any gate, a patch that makes unused code unreachable, is applied. That baseline is what "passes unchanged" is measured against. It is then meant to pass unchanged with every gate applied. A gate that would, by Claude's reading, break any check is not a zero-behavior-change gate, and it is reworked or dropped.